Three distinct hooks, each with a single call to action (CTA), plus sound-off captions when the ad is a video: that is part of what Claude is asked to draft for X Ads (Twitter Ads) creative. The supported benefit, proof point, action and offer terms are extracted from provided sources. The skill giving these instructions is `x-ads-creative-brief`, in the X Ads - Automations.app plugin on the Claude marketplace.